**Multi-hop questions over a knowledge graph**

A knowledge graph stores entities as nodes and typed relations as edges. Its payoff is multi-hop reasoning, which means answering a question by chaining facts that never appear together in one document. The Claude Cookbook knowledge graph guide, a Python notebook built on the Anthropic Python SDK and NetworkX, does this by writing the relevant part of the graph out as text triples and placing that text in Claude's prompt.

The relevant part is a neighborhood around one node. `serialize_subgraph(center, hops=2)` begins with the center node of the graph `G` as its only frontier. On each hop it gathers `G.successors(n)` and `G.predecessors(n)` for every frontier node `n`, so edges are followed in both directions. The nodes not seen before become the next frontier. After the last hop, the function takes `G.subgraph(nodes)` and writes every edge as one line:

```
(Buzz Aldrin) --[walked on]--> (Moon)
```

Duplicate lines are removed, and the rest are sorted and joined with newlines.

That text then goes into a prompt with three parts: an instruction, the triples inside `<graph>` tags, and the question.

```python
prompt = f"""Answer using only the knowledge graph below. Cite the specific edges that support your answer.
<graph>
{graph_context}
</graph>
Question: {question}"""
```

The instruction to cite edges makes the answer traceable, because each claim points to an edge that was extracted from a specific document. The notebook sends this prompt to `claude-sonnet-5-5`. Asked the same question with no graph, the model relies on pretraining, which may be correct for a famous topic such as Apollo 11. For a private corpus that Claude has no prior knowledge of, only the graph-grounded answer works at all.